**A negotiated discount and a team eager to start**

An online furniture retailer already has a discount in place. Its developer wants to start generating product descriptions for the catalog this week through the company's Google Cloud project. Her plan is to subscribe now, run the job, and let procurement sort out the pricing afterward.

With Claude Models on Google Cloud (Anthropic managed), which is the Claude API run by Anthropic with Google Cloud handling billing, that order costs her the discount on the early work. Discounts can't be applied to past usage, so the descriptions generated first could not be discounted later.

The conversation has to come first. She should contact the company's Anthropic or Google Cloud account representative before beginning any setup step, including the first one, subscribing in Google Cloud Marketplace. Either representative is a valid contact.